Standard retention, with no zero data retention (ZDR) coverage and no HIPAA eligibility, describes the data handling of one Claude Platform feature. It holds when an application calls `/v1/skills`, and it holds equally when a `/v1/messages` request uses `skills`. Both the definitions and the execution data are kept under Anthropic's standard policy. The feature is Agent Skills, which give Claude reusable instructions and resources.